AWS Mainframe Modernization is the service that Claude agents work with during mainframe to cloud transitions, as described in Anthropic's financial services guide to building autonomous AI agents. The agents map datasets to Amazon S3, convert legacy transaction systems into containerized microservices, and transform batch jobs into workflows. The guide says these transitions accelerate through comprehensive ecosystem analysis.